A developer writing alert rules for documents added to Claude needs to know when a list of Microsoft Purview sensitivity labels can be trusted as complete. In the Compliance API activity feed (`GET /v1/compliance/activities`), the answer depends on the `labels` array in a `purview_sensitivity_labels` value of type "found".

An empty array means every place where that file type can store a label was read, and the file has no label other than ones marked disabled or removed. A non-empty array is unordered, holds at most 16 labels, and has no two with the same `label_id` and `entra_tenant_id`. It may be incomplete: other labels can exist if part of the file could not be read, the file names more than 16, or an ID in it is not a GUID. Her rules should scan every entry instead of relying on the first.